Published cost estimates for legal summarization with Claude, such as Anthropic's figures for Claude Opus 5.5 and Claude Haiku 5.5, can differ from actual cost because output length varies by document and from run to run. To build your own estimate:

1. Summarize a few of your own documents.
2. Multiply each response's token counts by the model's rates.
3. Scale the average cost to your number of documents.